**AI Fluency for Scientists (beta): scope and outcomes**

Claude Academy offers AI Fluency for Scientists, currently in beta, as a structured program that teaches scientists to approach their work in an AI-fluent way. The course has 40 lessons and takes about 3 hours. It awards no completion badge.

Its audience is working scientists in the life sciences, whether their work is at the bench, computational or clinical. No experience with AI is required. A lesson takes between 2 and 7 minutes, and most lessons are hands-on exercises done in Claude.

By the end, a learner should have three abilities. The first is getting help with the analysis of sensitive data without sharing that data. The second is asking for answers that can be checked, meaning answers that show their code, their assumptions and their sources. The third is handing off a whole workflow and testing whether the result can be trusted.

Learners also build three things:

1. A workspace in which Claude already knows their research, so that they can stop explaining it.
2. An agent that finds the new papers in their field and reports to them every week.
3. A benchmark of five tasks that shows whether a new model is better at their own work.

A clinical researcher who has never used an AI tool belongs to the intended audience as much as a computational biologist does.